**More control over long conversations on the Claude API**

Developers running long conversations through the Claude API may want to adjust effort midway, give an instruction that lasts a single turn, or show their users something while an agent is busy. Anthropic addressed those three needs with three API betas, announced in its Claude changelog on September 1, 2026. They are called per-message effort, turn-scoped system messages, and progress notes from thinking, and the entry that introduced them carries the heading "Change effort and instructions partway through a long conversation."